Responding to email faster is the stated purpose of having replies drafted in the user's own voice. Superhuman Mail, a plugin in the Claude marketplace for Gmail and Outlook users, includes that capability among the three features its listing presents for staying on top of email. The name it gives this reply-drafting feature is Auto Drafts.